**`target` in a Create Federation Rule request**

`target` is the object in a Claude API Create Federation Rule request (`POST /v1/organizations/federation_rules`) that names the identity minted tokens act as. It is currently always a service account, written with the account's tagged ID and the type `service_account`:

```json
"target": {
  "service_account_id": "svac_01SDCCSbTxrXDpWc1phhtcfK",
  "type": "service_account"
}
```

The service account must already exist in the same organization, since an invalid reference is rejected with a 400 error. A `service_account_name` value is ignored on writes.